A support technician is at a developer's desk, trying to work out whether the laptop picked up both of the company's Claude Code policies or only one. So far he has been guessing by triggering commands and seeing which ones get blocked.

Claude Code reports this directly. In a session on that machine, he runs:

```
/status
```

The `Setting sources` line confirms which managed sources combined on the machine.

The check is useful after a change to `managedSourcesBehavior`, the managed setting (Claude Code v2.1.242 or later) that chooses between `"first-wins"`, the default, where the selected source supplies the policy, and `"merge"`, where every admin source contributes its keys. If merging seems absent, he should verify that the key is set in the highest-priority source, and in the MDM profile too when the machine doesn't receive server-managed settings.